**Q: Building a news digest bot. Is there an Anthropic-provided way for Claude to look up current information, or do I write my own search tool?**

Anthropic provides one: the web search tool. It launched in the Claude API on May 7, 2025, and it allowed Claude to access up-to-date information from the web, which is what a news digest needs.

A related tool with a similar name came later. The web fetch tool launched in beta on September 10, 2025, and allowed Claude to retrieve full content from specified webpages and PDF documents. For getting current information from the web, look at web search. For reading a particular page or PDF that you specify, look at web fetch.